Aisha drafts grant reports at a housing agency that uses Claude for government. On Thursday her requests start being refused, although she has barely used Claude that day. Earlier in the week she used it heavily.

Her self-managed seat tier, the bundle of models and spending that her organization defined, has two limits per user. The **Five-hour spend limit** sets in dollars how much each user can spend in a 5-hour window, and the **Seven-day spend limit** does the same for a 7-day window. Both apply at the same time, and whichever is reached first stops the user. Aisha can be well under the five-hour limit and still have reached the seven-day one, in which case further requests are refused until that limit resets. An organization owner can adjust either amount in the tier's **Edit** form at **People > Tiers**.